**What's the "PR #446" thing in my Claude Code footer, and why is it underlined in color?**

That's the PR review status badge. Claude Code shows it as a clickable link when your current branch has an open pull request. The underline color tells you the review state:

- green means approved
- yellow means pending review
- red means changes were requested
- gray means the pull request is a draft

To open the pull request in your browser, `Cmd+click` the link on macOS or `Ctrl+click` it on Windows and Linux. After the pull request merges or closes, the badge goes away.